**`events.send` inside the `events.stream` block**

`client.beta.sessions.events.send(...)` placed within the `with` block of `client.beta.sessions.events.stream(...)` is how the Python SDK starts a Claude Managed Agents turn stream-first. The stream is already live when the `user.message` goes out, and iteration follows.

```python
with client.beta.sessions.events.stream(session_id=session.id) as stream:
    client.beta.sessions.events.send(
        session_id=session.id,
        events=[{"type": "user.message", "content": [{"type": "text", "text": "Review the auth module"}]}],
    )
    for event in stream:
        print(event.type)
```

The order matters because a stream delivers only those events that occur after it opens.